**Can't find single-cell-rna-qc in the life-sciences marketplace. Where'd it go?**

It was removed. The README of anthropics/life-sciences, the Life Sciences Marketplace for Claude Code, names four skills that were taken out: `instrument-data-to-allotrope`, `nextflow-development`, `scvi-tools` and `single-cell-rna-qc`. They appear under its "Removed Plugins" heading, alongside the notice that the repository has been refocused on skills and no longer carries MCP connector plugins. The skills that the marketplace currently lists as available are `clinical-trial-protocol@life-sciences`, `scientific-problem-selection@life-sciences`, `clinical-trial-forecast@life-sciences` and `binder-gauntlet@life-sciences`.